In its guidance on restraint, the frontend-design skill from Anthropic's claude-plugins-official repository borrows a piece of advice that it attributes to Chanel. The wording Claude is asked to consider is: "before leaving the house, take a look in the mirror and remove one accessory." The skill places this beside its instructions to critique work during the build and to cut decoration that does not serve the client's brief.